**Thirty minutes for a profile-grant refresh in srt on Windows**

Thirty minutes, the same allowance as the install, is what Anthropic Sandbox Runtime (Windows, alpha) gives the automatic refresh of the user-profile read grant that `initialize()` performs before a session. On a large profile this one-time work may last minutes. Past the limit, no session starts and the rejection is `srt_win_timeout`. Trees that were completed are skipped on the following start, although any single tree has to be walked from its top again. To explain the wait to the user, pass the progress-reporting option `onWindowsProfileGrantProgress` to `initialize()`.